At a robotics company, an agent's sandbox runs on the firm's own build servers. A developer generates an environment key in the Claude Console, gives it to the worker process, points the worker at the AWS endpoint and finds that it can't authenticate.

The company uses Claude Managed Agents on Claude Platform on AWS, which Anthropic operates and AWS handles authentication for. Environment keys from the Claude Console don't work against the Claude Platform on AWS endpoint, and this is a difference from first-party Claude Managed Agents.

A worker on a self-hosted environment has two valid credentials here. It can sign requests with AWS IAM (SigV4, for which the service name is `aws-external-anthropic`), or it can use an API key generated in the AWS Console. The developer should replace the environment key with one of these.